**Two message types that Claude Sonnet 5 can't take in a retry**

*Chatty question, sorry. Our Claude Sonnet 5.6 conversations inject `system` entries into `messages` and sometimes change effort per message. I want to retry refusals on Sonnet 5 and redeem the credit. Doable?*

The retry is doable, but not with the credit. Claude Sonnet 5 supports neither `system` messages inside `messages` nor per-message effort. In a retry that you write yourself, leave both kinds of message out of the body, and send no fallback credit token.

Filter the outgoing request only. The `system` messages that you omit should stay in your stored conversation history, so build a separate copy of `messages` for the Sonnet 5 retry instead of deleting from the original.